**Can I treat a quiet inbox as "all clear" for risk detection? Self-hosted Claude Managed Agents, mail is configured and working.**

No, because several situations produce silence even with working mail:

- The check failed. A failed check sends no email.
- The check reached the daily spend limit. That check sends no email either.
- A server restart caused the daily check to fail. The email then waits for the next daily check.
- You dismissed the session. Risk detection emails about a dismissed session only if a later review flags it again.

Emails about flagged sessions also go out only when a daily check finds new high-risk ones. On a quiet day, open the risk detection page in the console and look for **Failed** or "Risk detection limit reached".